Two partners have a few weeks to show a government client something that works, and they are bidding against large advisory firms. Vulcan Technologies' founders faced that timetable. Tanner Jones and Aleksander Mekhanik started the company in April 2025, built a prototype of their first product for Virginia's governor's office by May 1, 2025, and won the contract over established consulting firms. The method was manual, as Jones, the CEO, recounted in Anthropic's November 2025 article on three YC startups: "The entire prototype was made using Claude. This was pre-Claude Code. It was literally copy-pasting scripts into the web app, swapping out methods." The two did this without a traditional engineering background, and they hired their CTO only after the prototype was built.